A backend developer named Tomasz keeps hearing colleagues mention Claude Code at stand-up. He has tried it twice, typed a few requests on a hunch, and still cannot say what the tool is doing or how people use it on an actual ticket. Scattered tips from chat threads have not added up to a method.

The place for him to start is the "Build with Claude" collection on Claude Academy. It includes material that covers three things in this area: what Claude Code is, how it works, and the core workflows for real work. That matches his gaps, since he lacks both a picture of the tool and a routine for applying it. He can open https://academy.claude.com/collections/build-with-claude and choose the Claude Code introduction. The same collection also teaches how to write skills that Claude Code follows.